**Which requests are bound by the project grouping limits?**

*A teammate says any Usage and Cost Analytics API request that mentions a project gets the short date ranges. Mine only has `claude_project_ids[]`. Am I affected?*

You aren't. The limits on grouping by project or project tag cover requests that group by project, by project tag, or by both. A request that merely filters, whether with `claude_project_ids[]` or with a `tags[claude_project]` filter, is outside them. Once you add `group_by[]=claude_project_id` or a tag grouping such as `group_by[]=tags.claude_project[cost_code]`, they apply, and breaking one returns a `400` error.

Reports that include chat and session tags have their own limits on grouping by `tags.claude_apps`. Project and project tag reporting is in beta under the header `analytics-usage-cost-2026-08-24`.